**`serverCommand` matching is exact**

A `serverCommand` entry in Claude Code's `allowedMcpServers` or `deniedMcpServers` list matches a stdio MCP server only when every argument is the same and in the same order. Take this entry:

```json
{ "serverCommand": ["npx", "-y", "@modelcontextprotocol/server-filesystem", "."] }
```

It matches neither of the following commands. The first drops `-y`, and the second appends an extra argument:

```json
["npx", "@modelcontextprotocol/server-filesystem", "."]
["npx", "-y", "@modelcontextprotocol/server-filesystem", ".", "--flag"]
```